**Server certificate renewal from the new CA**

Server certificate renewal is how a new certificate authority (CA) goes into use on a Claude Enterprise MCP tunnel where you supplied the server certificate. Once the new CA has been added to the tunnel, renew the certificate from that CA on every install, without skipping any. Verify each renewed certificate with the new `ca.crt`, the certificate file of the new CA.